**Q: Writing a runbook for our admins. What decides Claude's behavior in a Claude Tag channel that has no reply mode saved?**

What people did earlier decides it. In the Claude Tag API (beta, Claude Enterprise organizations only), such a Slack channel shows `null` for `reply_mode`, with the source `default` in a read of the values that apply. Your runbook needs three cases:

* A person chose a mode in Slack that isn't stored, for example before the channel was set up. That mode still applies.
* A person attached the channel to an on-call setup before Claude's first use. The channel can start at `always_awake`, and that person can pick another mode.
* Neither happened. Claude uses `automatic`, reading the channel and replying when it can help.